**Q: I'm about to run Binder Gauntlet's GPU steps on our cluster through Claude Code. Is there anything I should tell the session up front?**

Yes. The Binder Gauntlet cluster guide, in Anthropic's anthropics/life-sciences repository, covers Route B, where each GPU step of the binder design loop becomes a batch job submitted with `kubectl` or `sbatch`. It gives six rules to paste into your first message:

1. Stay in the box.
2. Name, label, and remove narrowly.
3. Bounded jobs only.
4. One job per tool per batch of candidates.
5. On failure, change something.
6. Pull back tables and selected models.

The guide describes Route B as written down but not yet run on a customer's cluster, so expect to adjust node selection, storage and the image for your site.